Omar's five-person web team looks fully staffed on paper, yet one engineer is on call and another is away for part of the cycle. He needs to see how much time the team really has and whether the planned work exceeds it.

The capacity template of the `/sprint-planning` skill, in Anthropic's product-management plugin (repository anthropics/knowledge-work-plugins), lists each person's available days, allocation in points or hours, and notes such as PTO or on-call, with a total row:

```markdown
| [Name] | [X] of [Y] | [X] points/hours | [PTO, on-call, etc.] |
| **Total** | **[X]** | **[X] points** | |
```

The plan also states planned capacity in points and sprint load in points as a percentage of capacity, so Omar can compare the two:

```markdown
### Planned Capacity: [X] points | Sprint Load: [X] points ([X]% of capacity)
```